**Q: I removed a manager from Manage access in smart reports, but he still shows up in the "Smart Reports delegates" group. I thought removal always cleaned that up?**

It does so only in one case. Claude Enterprise creates the **Smart Reports delegates** group, along with an automatic custom role of the same name, the first time a delegate is saved. When you remove a person in **Manage access**, they're taken out of that group only if the automatic role is the sole thing using it. When the group is used by anything else, the membership stays, and you need to remove him yourself in **Organization settings > Groups**.